A cell culture team wants to analyze growth counts alongside absorbance readings from the same experiment. The counts come from a cell counter, and the other measurements come from a plate reader and a spectrophotometer. None of the exports share a layout, so the comparison keeps being postponed.

These are the kinds of instruments that the Instrument Data to Allotrope skill for Claude is meant to handle: cell counters, plate readers, spectrophotometers and others. The skill standardizes their disparate outputs into a consistent format, either Allotrope Simple Model (ASM) JSON or flattened 2D CSVs. That format is intended for three uses: downstream analysis, regulatory submissions, and integration with enterprise data systems. For this team the goal is analysis, so they install `instrument-data-to-allotrope` from its ZIP file in Claude.ai or Claude Code and convert all three exports to the same format.